Paged at night about a build job, an on-call engineer called Rafael has only a shell and a rule ID beginning with `fdrl_`. He wants one command that prints the rule's current settings.

Plain curl against the Claude API's Get Federation Rule endpoint does this. It retrieves a federation rule, the authorization rule that binds an external OIDC identity to Anthropic. Rafael puts the ID in `FEDERATION_RULE_ID` and runs:

```bash
curl https://api.anthropic.com/v1/organizations/federation_rules/$FEDERATION_RULE_ID \
    -H 'anthropic-version: 2026-10-21' \
    -H "Authorization: Bearer $ANTHROPIC_API_KEY"
```

The variable name `ANTHROPIC_API_KEY` can mislead. Its value here must be an OAuth access token with the `org:admin` scope, obtained from `ant auth login --scope org:admin` or from a workload identity federation rule. An Admin API key in that variable is not accepted. A 200 response contains the `FederationRule` object as JSON.